**The main flow of tres-rollup-rules**

tres-rollup-rules, part of the TRES Finance plugin for Claude Code, calls its main flow **data-driven discovery**. Claude finds rollup candidates in the data, validates each one against real transactions, and then presents and creates the rules. This full pipeline, Steps 0–6, runs when a user asks to suggest, create or propose rollup rules. Two other requests are routed elsewhere: "show my rollup rules" only lists the existing rules and then stops, and "delete a rollup rule" follows a separate deletion procedure.